**Q: A user forwarded me a Claude Desktop card, "Couldn't start Claude Code", asking IT to fix the settings file on the SSH host. The details suggest a `chmod`. Fine to run it?**

Don't. Avoid both `chown` and `chmod` on the existing file, even where the details propose them, because an account that has the file open can still write to it.

The card `Couldn't start Claude Code on <host>`, with the text "Send the details to your IT team so they can fix the settings file on `<host>`", refers to `/etc/claude-desktop-ssh/settings.json`. Until that file and the folders above it meet the conditions for setting the time limit on the host, the remote server won't start any new engines (Claude Code on the host). Read **View details** to choose the right repair.